**Q: Saw `enableWeakerNestedSandbox` in the TypeScript Agent SDK types. What is it, and is it on unless I disable it?**

It is off unless you turn it on. `enableWeakerNestedSandbox` is a boolean field of `SandboxSettings`, the object that the TypeScript Agent SDK (`@anthropic-ai/claude-agent-sdk`) accepts as the `sandbox` option of `query()`. It defaults to `false`. Setting it to `true` enables a weaker nested sandbox, and its purpose is compatibility. The nested sandbox you get this way is weaker, so the setting trades strength for that compatibility.

```typescript
options: {
  sandbox: {
    enabled: true,
    enableWeakerNestedSandbox: true
  }
}
```